**How Phase 0 (Discover) of oncall-kit setup runs, step by step**

Phase 0 of the `oncall-setup` skill in Anthropic's oncall-kit repository binds abstract capabilities to the tools a team actually has connected. These are the steps the skill gives Claude.

1. **Note the surface.** Claude records in `STACK.md` whether it is running in the Slack channel or in a local Claude Code session in the repo. Phases 0–3 work from either place, but Phase 4 requires the channel. A local user is told early that Phase 4 needs `@Claude` invited to the on-call channel and to each alert channel to watch, and a Claude org Owner adding the repo to the channel's access bundle. `TAG-SETUP.md` splits the self-service tasks from the Owner's tasks and includes a paste-ready request message.
2. **Enumerate** every tool or connection in the session.
3. **Probe read-only.** Claude lists one dashboard, runs one trivial log query, lists the last 5 pages or incidents and reads CODEOWNERS, recording what worked, what returned 403 and what doesn't exist.
4. **Classify** each connection into one of seven capability slots, so that vendors are named nowhere else in the kit: `metrics` (dashboards, time-series), `logs` (searchable log store), `pager` (paging and incident history), `code` (PRs, diffs, CODEOWNERS, deploy history), `alert-channels` (Slack channels carrying alerts and incident chatter), `incidents` (where incident records live) and `deploys` (a deploy or release feed, if separate from `code`).
5. **Write `STACK.md`** from `templates/STACK.md`, with one line per capability naming its connection, plus probe results and gaps.

At the gate, Claude posts the capability map and asks three numbered questions: confirm or correct each binding, name any alert channels it missed, and explain how an incident is declared today. The third question is mandatory, since a guessed declaration convention poisons everything downstream.